**Q: New to the Anthropic C# SDK here. For `client.Messages` I used `UserMessageParam` and `ToolUseBlock`. Do those names carry over when I switch to `client.Beta.Messages`?**

They change. Calls through `client.Beta.Messages.*` use the types in `Anthropic.Models.Beta.Messages`, and in Anthropic 13.1.0 the message and block types in that namespace start with `Beta`. A user turn is a `BetaUserMessageParam`, Claude's reply is a `BetaMessage`, and a tool call inside that reply is a `BetaToolUseBlock`. All block param types, meaning the content blocks you place in a request, take the prefix as well.

Don't extend the rule to every type, because the prefix is inconsistent in this namespace. `MessageCreateParams`, `MessageCountTokensParams`, `Speed`, `Display`, `Effort` and helper unions such as `Tool` and `ContentBlock` stay unprefixed even in their beta form.